**Three concerns behind skill design**

Keeping token usage low, working well next to other skills, and running on different surfaces without modification (where the environment supports the skill's dependencies) are three aims in designing a skill for Claude. Each has a name in Anthropic's guide to building skills for Claude, which calls them progressive disclosure, composability and portability, in that order. The guide presents the trio as the core design principles of skills, which are folders containing a `SKILL.md` instruction file.